**Fibery**

Fibery is a modular work platform in which teams build the tools they run on. Its listing in the Claude marketplace describes it as "an operating system for orgs run by nerds." The listing also makes a claim about how Fibery connects information: everything can link to everything else, and Fibery says this keeps work from getting lost between teams. The same listing presents the Fibery plugin, which connects Claude to a Fibery workspace.